SEP-2164, titled "Standardize Resource Not Found Error Code", is a Standards Track proposal for the Model Context Protocol (MCP), created on 2026-01-28. It standardizes the error that an MCP server returns when a client requests a resource that does not exist, settling on JSON-RPC code `-32602` (Invalid Params). Its status is Final, so the text is kept as a historical record of the design as accepted and does not reflect later protocol changes. For authoritative requirements, consult the current MCP specification and its changelog.